**Monthly API credits when upgrading from Claude Max or Ultra to Team**

Monthly API credits claimed on a Claude Max or Ultra plan are linked to that individual plan. When you upgrade to a Team plan, your Max/Ultra link ends. The team has credits of its own, which a Team Owner or Primary Owner can claim. That claim becomes possible once the Team plan has been active for seven days.